Planning for the new year, platform engineer Tom lists the scripts his team runs inside Claude Code cloud sessions with a Claude Console API key. Some send prompts, some upload files, and one pulls usage reports. He wants to know which will stop working.

In Anthropic-hosted cloud sessions with **None** or **Limited** network access, some Claude API calls made with another organization's credential fail starting the week of December 14, 2026. Console keys count as another organization's, since sessions run in the claude.ai organization. Blocked calls include Messages, Files, and Managed Agents requests, and scheduled task triggers. From January 13, 2027 UTC, they also include Admin, Analytics, and Compliance API requests. Tom's prompt and upload scripts fall under the first date, and a report built on the Analytics API falls under the second. He can move them to a machine, CI, or servers.